A graduate student reviewing industry reports for a methods seminar wonders why one of them covers so short a period. The report is Anthropic's "How people are using Claude Cowork," which drew on three recent complete weeks, May 11–31, 2026. Anthropic explained that it avoided a longer span because the category shares shifted around May 11. The shift was consistent with a change in Anthropic's labeling pipeline, the process that assigns categories to sessions, rather than a change in how users behaved. According to Anthropic, every reported share was computed entirely after that change, so the figures are correct under either explanation. In her seminar notes, the student can record the short window as a deliberate choice to keep one side of the May 11 shift.